**My understanding is that the Claude Managed Agents event stream only shows the agent's text once a response is complete. Our users stare at a blank panel until then. Is that just how it is?**

It doesn't have to be. Event deltas put live previews of the agent's response text on the session event stream while the model is still generating it. They arrive on that same stream, the one your application reads for the session.

For your panel, that means rendering the preview text as it comes in, so a user who asked for a long report sees it take shape during generation and not only at the end.